**Q: I was browsing anthropics/life-sciences on GitHub and found `clinical-trial-forecast/prompts/integrator.md`. What is that file for?**

It is a prompt in Anthropic's Clinical Trial Forecast skill, which estimates the probability that a registered clinical trial meets its goal. The integrator prompt tells an agent to maintain the evolving synthesis, a running written summary of the evidence, for one section of a report. The file is a template whose placeholders are written in double braces. Its opening line shows several of them:

```
You maintain the evolving synthesis for ONE report section of a {{report_kind}} on "{{indication}}" (goal: {{goal}}): section "{{section_title}}" — question: {{section_question}}.
```

Those placeholders supply the report kind, indication, goal, section title and section question. Others include `{{program_horizon}}`, `{{modeling_goals}}` and `{{answer_files}}`.